**The MCP Inspector's DPoP key**

The DPoP key, which the MCP Inspector uses to sign proofs for sender-constrained tokens, is stored with the tokens and cleared with them. Its private half goes to the secret store (the OS keychain when one is reachable) and is never written to `oauth.json`. Under `MCP_INSPECTOR_PERSIST_TOKENS=none`, the key is not persisted at all. In the Network log, the `DPoP` request header is redacted just like `Authorization`. DPoP follows an experimental MCP extension and is off by default.